`client.getCommandClient()` is needed to activate the command channel, the custom messaging path between participants, in a Zoom Video SDK Web session. If it is not called after joining, the channel may never connect and the `command-channel-status` event will never fire, according to the Zoom plugin in Anthropic's knowledge-work-plugins repository.

```javascript
await client.join(topic, jwt, userName);
const cmdClient = client.getCommandClient();
```